**Claude Opus 5.5: An Overview**

Claude Opus 5.5 is a language model from Anthropic and the first model in the Claude 5.5 family. Anthropic positions it against two other Claude models. On capability, the company says Opus 5.5 performs at the level of Claude Fable 5.1 on most work. On cost, it says Opus 5.5 is about 40% cheaper to run than Claude Opus 5 on typical workloads. Both claims carry qualifiers: the comparison with Fable 5.1 covers most work rather than all of it, and the saving is an approximate figure for typical usage. Anthropic also reports that Opus 5.5 generates output more than 30% faster than Opus 5.

Three specifications describe how much the model handles and how it reasons. Its context window, the amount of text it can work with at once, is 1M tokens by default. (Tokens are the small units of text that a model reads and writes.) Its maximum output is 128K tokens. Adaptive thinking, the model's reasoning mode, is always on.

Claude Opus 5.5 is offered on five platforms:

- the Claude API
- Amazon Bedrock
- Claude Platform on AWS
- Google Cloud
- Microsoft Foundry

Amazon Bedrock and Claude Platform on AWS are separate entries in Anthropic's list, and the model is available on both.